**`sample_size_calculator.py` with `--type continuous`**

`scripts/sample_size_calculator.py` is the script that the clinical-trial-protocol skill, in Anthropic's anthropics/healthcare GitHub repository, runs during Step 4 (Protocol Operations and Statistics). For a continuous endpoint, meaning a mean change or score change, it takes the expected effect size and the standard deviation from the user. It also takes alpha, power, dropout and a superiority or noninferiority design, and it writes its result to a JSON file.

```bash
python scripts/sample_size_calculator.py \
  --type continuous \
  --effect-size [user provided value] \
  --std-dev [user provided value] \
  --alpha [user provided or 0.05] \
  --power [user provided or 0.80] \
  --dropout [user provided or 0.15] \
  --design [superiority or noninferiority] \
  --output waypoints/02_sample_size_calculation.json
```